When an unfamiliar error code turns up during work with Enterprise Frontier Safeguards (EFS), the admin needs somewhere to look it up. The same need arises if a change is turned down or a control can't be found. At a company that provides Claude to its own customers, each of these three cases leads to the platforms guide named "Troubleshooting", which supports the EFS beta.